An equity research initiation report produced with Anthropic's initiating-coverage skill is supposed to devote 2,000-3,000 words to projection assumptions and another 1,500-2,000 words to scenario analysis. The first is described as "detailed" and the second as "comprehensive." Claude gets both word ranges from the final reminder in the Task 5 (Report Assembly) workflow, the file `task5-report-assembly.md`, which sits among the skill's references in the equity-research plugin of the anthropics/financial-services GitHub repository.